At a marketing agency on Claude's Team plan, the admin relaxed the rule for channel posts back in October 2026. Copywriter Jonas nevertheless has to confirm each post that Claude makes for him in chat, and he asks when that will change.

The date that matters is December 9, 2026. On or after that day, users on Team and Enterprise plans can choose Always allow for any Teams write tool of Claude's Microsoft 365 connector that their admin sets to Always allow. These are the tools for sending a chat message and for posting or replying in a channel. Jonas needs both conditions: the admin's setting on that specific tool and his own choice of Always allow. The exception doesn't apply in organizations that have enabled HIPAA.